To send traffic from Claude Code's Bash sandbox through a proxy you run yourself, pick the key by protocol: HTTP traffic uses `sandbox.network.httpProxyPort` and SOCKS traffic uses `sandbox.network.socksProxyPort`. User, project, local and managed files all accept both. Letting the sandbox proxy read HTTPS requests is a separate matter, because the proxy has to terminate TLS. The key for that is `sandbox.network.tlsTerminate`, which belongs only in `~/.claude/settings.json` or managed settings.